Rafael tags Google Cloud resources out of habit, and the key he wants to reuse for a Claude-based parking-permit helper already carries tags for team and cost center. His draft of a new tag for Anthropic begins `anthropic-org-org_` and continues in capital letters.

That draft has two mistakes. Claude's customer-managed encryption keys (CMEK) on Google Cloud KMS expect the organization label `anthropic-org-<ORGANIZATION_UUID>=true`, in which the UUID is the Anthropic organization ID in lowercase and stripped of its `org_` prefix. Reusing an existing key is allowed, provided the label is added first, and verification fails without it. This gcloud CLI command adds it and keeps Rafael's existing labels:

```bash
gcloud kms keys update <your-key-name> \
  --project=<your-project-id> \
  --location=<region> \
  --keyring=<your-keyring-name> \
  --update-labels=anthropic-org-<ORGANIZATION_UUID>=true
```

Afterward he moves on to granting Anthropic's service account access to the key.